**Flexible guidance in the Agent Skills template pattern**

Flexible guidance is the looser setting of the template pattern, in which an Agent Skill on Claude Platform provides an output format. It fits cases where adaptation is useful. The template is offered as a default, its placeholders invite judgment, and sections may be changed:

````markdown
## Report structure

Here is a sensible default format, but use your best judgment based on the analysis:

```markdown
# [Analysis Title]

## Executive summary
[Overview]

## Key findings
[Adapt sections based on what you discover]

## Recommendations
[Tailor to the specific context]
```

Adjust sections as needed for the specific analysis type.
````